**Q: Provisioning of our MCP tunnel went fine, but I only allowed `api.anthropic.com`. What else does it talk to once it's running?**

That host covers only the setup component. An MCP tunnel on Claude Platform (research preview) needs three outbound paths:

| Component | Destination | Port / protocol | When |
| --- | --- | --- | --- |
| Setup component | `api.anthropic.com` | 443 TCP | Provisioning and token rotation |
| cloudflared | Tunnel edge: `198.41.192.0/19`, `2606:4700:a0::/44` | 7844 TCP and UDP | Runtime |
| Proxy | Your upstream MCP servers | As configured | Runtime |

Open 7844 for both TCP and UDP to the edge ranges, let the proxy reach your Model Context Protocol (MCP) servers, and keep 443 open, since token rotation still uses it.